**Q: I do nearly all my iOS work in the Simulator and only plug in a phone before release. Will I lose access to Claude there once I adopt App Attest?**

You can still reach the Claude API from the Simulator, but not through App Attest. Authenticate with an API key while you're developing there.

App Attest, which lets an iOS or macOS app prove to Anthropic that it's a genuine build and receive an access token, requires a physical device. The Simulator can't perform it. Neither can hardware without a Secure Enclave, so a physical machine lacking one is ruled out too. To exercise the App Attest path itself, run the app on a physical device that has a Secure Enclave.